**Zero or non-zero: reading the first authentication result in the Zoom Windows Meeting SDK**

A `0` at the start of authentication is good news, but the app still has to wait, because the outcome is reported later through the `onAuthenticationReturn` callback. Any non-zero number signals an immediate error, and the format of the JWT (JSON Web Token) is the thing to check. That is how the guide in the partner-built Zoom plugin for Claude interprets the value. The zero is `SDKERR_SUCCESS`, a value of type `SDKError`, and the call that returns it is:

```cpp
g_authService->SDKAuth(authContext)
```